**New to this. My agent only works on a GitHub repo and some files that I attach to the session. Must I allow any hosts in my Claude Managed Agents environment for those?**

No. In a Claude Managed Agents (beta) cloud environment, files, memory stores and GitHub repositories that you attach to the session stay available even under the strictest setting, which is `limited` networking with no other fields set. That configuration allows no hosts at all. If the agent later needs the network, `limited` mode offers three controls: `allowed_hosts` names the hosts that the sandbox may reach, while `allow_package_managers` and `allow_mcp_servers` open additional access when set to `true`. This Python SDK config fragment uses all three:

```python
"networking": {
    "type": "limited",
    "allowed_hosts": ["api.example.com"],
    "allow_mcp_servers": True,
    "allow_package_managers": True,
}
```